**`IP addresses are not supported`**

`allowed_domains.0: IP addresses are not supported; provide a plain hostname like "example.com"` is the message that Claude Managed Agents (beta header `managed-agents-2026-04-01`) returns when the first item of an `allowed_domains` list is an IP address. The prefix gives the list name and the zero-based position of the offending item. Every IP form is refused in `web_search` and `web_fetch` domain lists: IPv4, IPv6, bracketed addresses and numeric shorthand like `127.1`. The site's domain name goes in its place.